**Custom headers with `ant` on Google Cloud: possible?**

Not on Claude Models on Google Cloud (Anthropic managed). There, `ant`, the Claude Platform CLI, ignores the `ANTHROPIC_CUSTOM_HEADERS` environment variable, so custom headers are not available.

That variable is otherwise how the latest version of `ant` adds your own HTTP headers to API requests, written as `Name: value` with one header per line. Setting it has no effect on this platform, which you configure through flags such as `--google-cloud-project` and `--google-cloud-location`. To inspect the headers a command really sends, run it with `--debug`, which prints the full HTTP request and response to stderr.